At a regional hospital group, the accounting manager keeps learning on the fourth day of closing the books that a task stalled two days earlier. She wants problems to surface sooner without long meetings.

Anthropic's finance plugin includes a close-management skill that recommends a brief, 15-minute daily standup during the close period. The meeting has four steps:

1. Review the status board, walking through open tasks and flagging any that are behind.
2. Identify blockers, surfacing any issue that prevents a task from being completed.
3. Reassign or escalate, adjusting ownership or escalating blockers so they are resolved quickly.
4. Update the timeline: if any tasks are at risk, meaning in progress but possibly missing their deadline, assess the impact on the overall close.

Qualified financial professionals should review all close activities, since the skill assists with workflows and does not provide financial advice.